**Q: Just checking that I have this straight: Claude Duet is its own app, apart from the regular Claude app?**

You have it right. Anthropic says Claude Duet, where Claude works as a proactive agent, lives in an app of its own, separate from the main Claude app. It is available as a standalone app on iOS and Android, and on claude.ai. The two are still linked through your account, since Claude Duet carries over your memory, skills, and connected apps and shares your plan's usage limits. As for the future relationship, Anthropic said that what it learns from users will shape how the two work together.